**How to check data residency support before moving a workload to Claude Platform on AWS**

Data residency is the set of geographic controls on Claude Platform. It has two independent settings: inference geo (the `inference_geo` value, which controls where the model runs) and workspace geo (where data is stored at rest and where endpoint processing such as code execution occurs). Run these checks before a move from the first-party Claude API.

1. **Write down every model the workload calls.** Compare them with the models that support data residency on Claude Platform on AWS. The set is identical for the Messages API and for Claude Managed Agents:
   - Fable: Claude Fable 5.2, Fable 5.1, Fable 5
   - Opus: Claude Opus 5.6, Opus 5.5, Opus 5, Opus 4.8, Opus 4.7, Opus 4.6
   - Sonnet: Claude Sonnet 5.6, Sonnet 5.5, Sonnet 5, Sonnet 4.6
   - Haiku: Claude Haiku 5.5

2. **Flag any Mythos model.** The AWS platform lists no Claude Mythos model for data residency. Claude Mythos Preview has the narrowest coverage: it is listed on the first-party Claude API alone, and on neither Claude Platform on AWS nor Claude Models on Google Cloud (Anthropic managed).

3. **Drop any setup step that chooses a workspace geo.** On Claude Platform on AWS, workspace geo cannot be configured, whether the traffic goes through the Messages API or through Managed Agents.

4. **Record the value that agent sessions will use.** Managed Agents sessions on Claude Platform on AWS run with workspace geo `"us"`, which is currently the only workspace geo available.

A workload on Claude Opus 4.8 passes steps 1 and 2. One on Claude Mythos 5.1 or Claude Mythos Preview fails both.